Personal Finance, Claude's beta for seeing your balances and spending and asking about your own money, is offered on Pro, Max and Ultra plans in the US, and several limitations currently apply. Only US banks can be linked. The feature isn't available in Claude Duet. Data exports don't yet contain your saved Personal Finance dashboard, the page of widgets that shows things such as spending, cash flow and subscriptions.